Chopping long oral-history transcripts into small pieces has become a chore for the developer of a genealogy research tool. She built the splitter on the guess that Claude on Azure accepts only short inputs, and she also expects to be tied to a single client library.

Neither guess holds for Claude in Microsoft Foundry. The 1M-token context window is one of the features available there, so she can reconsider how much splitting her transcripts need.

She also has three ways to send requests. Anthropic's client SDKs support Foundry through a platform-specific package or client class. Direct HTTP requests work too, for example with cURL. The `ant` CLI is a third route, from the command line. She can try a transcript with cURL or `ant` first and move to an SDK for the application itself.